**Restoring a backup of the transcript**

An operator notices that turns 5 through 12 of a Claude Haiku 5.5 conversation were sent without the thinking from turn 1, and reloads a fuller copy that still has it. On the next request, the reasoning generated in those eight turns becomes invalid, because it was produced while the first block was gone. Under the Claude API's preserved thinking, taking a block out is a permanent step and the block should not be put back.